**Node drains are scheduled tonight. Can I rotate our MCP tunnel token by hand beforehand and patch the cluster tomorrow?**

Don't split it. For an MCP tunnel (research preview on Claude Platform) installed by Helm without programmatic access, clicking **Rotate token** on the tunnel detail page in the Claude Console invalidates the current token immediately. Until the Secret is updated and the rollout finishes, any pod that restarts with the old token, whether from a node drain, an eviction or an OOM, cannot reconnect.

Right after the click, run both commands:

```bash
kubectl -n mcp-tunnel create secret generic mcp-tunnel-token \
  --from-literal=tunnel-token='eyJ...' --dry-run=client -o yaml | kubectl apply -f -
kubectl -n mcp-tunnel rollout restart deploy/mcp-tunnel
```

For stricter availability requirements, use programmatic access, where the chart rotates the token atomically.